Lena's debug log confirmed it: the deployment skill she needs from a third-party Claude Code plugin loads without its automatic checks, because other skills from the same plugin used up the allowance first.

In Claude Code v2.1.304 or later, the skills from one source (a project, the personal skills folder, or a single plugin) can register at most 1,024 hooks per session, with matchers totalling at most 16,384 characters. The lasting fix is to declare fewer hooks or shorter matchers, either in the affected skill or in other skills from its source, and then start a new session.

Because the plugin isn't Lena's to edit, she asks its author to make that change. In the meantime she starts a new session and invokes the deployment skill before any other skill from that plugin, since the totals build up skill by skill.